A Claude Code user might ask about plugin architecture, best practices or `${CLAUDE_PLUGIN_ROOT}` usage. They might instead request to "scaffold a plugin", "create a plugin", "set up plugin.json", "configure auto-discovery", "add commands/agents/skills/hooks", "organize plugin components" or "understand plugin structure". Any of these requests, according to the skill's own README, leads Claude Code to activate plugin-structure, a skill from the plugin-dev toolkit.